A person waiting on an answer, an agent that keeps looping and a reply that runs too long are three different problems for an application on the Claude API, and each calls for counting something different. The waiting person calls for a limit on seconds. The runaway loop is met with a limit on calls. The overlong reply points to a limit on tokens.